**Connected apps in shared Claude artifacts**

A shared Claude artifact that pulls from connected apps uses the viewer's connections, not those of the person who made it. When a viewer can't access a data source, that part of the artifact shows an error instead of the creator's data. A Claude Data dashboard shared with live sharing is the exception: it shows people in your organization results from your connection.